To judge whether a plugin in Claude Platform's Plugins API came from your own upload, you sometimes compare release notes with the text you uploaded. That comparison is made on a version, so for a plugin you first have to pick the right one. Get the plugin, take the version ID it points to, read that version, and look at `release_notes` there. The plugin field that supplies the ID is `latest_version_id`.